User deletion of a chat in claude.ai removes the chat's message content, attached files, tool-generated files and artifacts, apart from certain documented content that remains after a delete. For a Claude Enterprise organization, the chat does not vanish from the Compliance API. List chats continues to include it, showing `deleted_at` populated and an empty `name`, and its messages are returned without their content.